**Cache lifetime in Claude Code**

Cache lifetime is how long a cached prefix, the already processed start of a Claude Code request, survives without activity. Each request that hits the prompt cache resets the timer, so the cache stays warm while you keep working. After a long enough gap the prefix expires, and the next request recomputes the full input and re-establishes the cache. That first turn back can be noticeably slower.